Install as app, the beta option in Claude Desktop that makes a Claude artifact into a desktop app, has different defaults on Team and Enterprise plans. On Team plans it is on by default, though some organizations start with it off. On Enterprise plans it is off until an Owner turns it on. Anthropic stated these defaults in the Claude changelog on November 24, 2026.